# When the MCP Inspector CLI can start a browser login

A typical CI job has no terminal attached to stdin or stderr, so no person is there to finish an OAuth login. The MCP Inspector CLI starts interactive OAuth only if one of those two streams is a TTY or `MCP_AUTO_OPEN_ENABLED=true` is set. One stream is enough: a command ending in `2>&1 | tee` pipes stderr but keeps stdin on the terminal, so it qualifies. Lacking both conditions, the CLI skips the callback wait of up to fifteen minutes and stops quickly with `auth_required`.